**Q: How can we prompt staff to bring their old Claude for Government Web chats into Claude Desktop? And if they dismiss the prompt once, is it gone for good?**

Use **Show the Claude for Government Web import banner** under Config > Appearance, which Claude for Government release 2026.09.24.2 added. For organizations linked to Claude for Government Web, Claude Desktop 2.9939.2 or later shows members a banner inviting them to bring over their chats and projects. One skip isn't necessarily final. Release 2026.09.30.1 let the banner come back a few days after a member skips it, until they run the import or have skipped it a few times. That return behavior needs Claude Desktop 2.16120.0 or later.